Every time a newer Opus model came out, Farah, who manages a marketing team, went through her channels and changed the model Claude used in each one by hand. She kept a calendar reminder for the chore and still missed a channel now and then.

Claude Tag gained an option for this in the Claude Code 2.1.284 release (September 28, 2026): model family choices such as "Opus (latest)". A family choice names a line of models instead of one version, so it follows the newest model in that family. It can be picked for a thread, as a channel default, or for a person's own DM. Farah selects "Opus (latest)" as the default in each channel once, and does the same for her DM with Claude.